**Worked example: a day of strategy preparation with Claude in Chrome**

Consider a product manager who needs a competitor comparison and some internal numbers for a strategy meeting. Her steps follow uses that Anthropic describes for Claude in Chrome, its browser extension.

She opens the side panel, which runs a full Claude Cowork session. The skills, plugins and connectors she built earlier are already there, with no browser setup needed.

First comes competitor research. Claude in Chrome visits competitor sites and pulls their pricing, features and positioning, and Claude Cowork compiles the results into a formatted PowerPoint deck.

Next she needs her own figures. Claude navigates her analytics dashboard, extracts the numbers and compiles a summary. One more figure sits in a legacy portal that has no API. Claude can still reach it, since it works with her existing login on the open tab, as it would with an internal tool, admin console or invoice system. She drags the portal tab into Claude's tab group so that Claude works across it and the dashboard together.

In the evening she has Claude read her calendar, pull context from email threads, flag which meetings need preparation and book rooms where they are missing.

The next morning she picks the session up on mobile without re-explaining anything. Every conversation saves to her history, and sessions belong to her account rather than to the machine, so desktop would have worked as well. A skill she saved in the panel can also run from any surface.